The first position in `messages` belongs to the signed summary after a conversation has been compacted with the Claude API's on-demand compaction beta (`compact-2026-09-04`). The summary's `compaction` block can stand alone as an `assistant` message, or it can open the content of the first message, `user` or `assistant` alike. An application that forgets to remove some summarized messages and leaves them ahead of the block gets a 400 response, and the error is named `compaction_block_misplaced`.